# Design note: one set of annotations for two weather tools

**Context.** The weather server written with the TypeScript SDK for the Model Context Protocol (MCP), version 2.0.0 or higher, offers the tools `get_alerts` and `get_forecast`. Neither changes anything. Each reads from the National Weather Service (NWS) API, a service outside the server.

**Decision.** Since the tools behave alike in this respect, they share a single annotations object:

```typescript
const weatherToolAnnotations = {
  readOnlyHint: true,
  destructiveHint: false,
  idempotentHint: true,
  openWorldHint: true,
};
```

**Where it goes.** Registration has the form `server.registerTool(name, config, handler)`. The third argument is an async function that gets the tool's input arguments. The second is where the shared object is passed, in `annotations`, next to `title`, `description`, `inputSchema` and `outputSchema`:

```typescript
server.registerTool(
  "get_forecast",
  {
    title: "Get Weather Forecast",
    annotations: weatherToolAnnotations,
    description: "Get weather forecast for a location.",
    inputSchema: z.object({ /* latitude, longitude */ }),
    outputSchema: forecastOutputSchema, // zod object describing the result
  },
  async ({ latitude, longitude }) => { /* ... */ },
);
```

**Benefit.** Annotations are addressed to the host, meaning the application that connects to the server, such as Claude for Desktop. These values report that the tools are read-only and that their data originates in an outside service. With that information a host can, for example, run the tools without asking the user to confirm every call.

**Limit.** An annotation is a hint and guarantees nothing about what the tool does. A host should act on annotations only for servers that it trusts.